**Auto mode (Claude Code)**

Auto mode is a permissions mode in Claude Code that Anthropic introduced on March 24, 2026. A permissions mode determines how Claude's actions get approved. In auto mode, Claude makes permission decisions on the user's behalf, and safeguards monitor actions before they run. This differs from Claude Code's default permissions, under which every file write and bash command asks the user for approval.